**Q: What ends up in the final report from the LSEG plugin's `/research-equity` command, and how is the forward P/E worked out?**

The last workflow step of `/research-equity`, in the partner-built LSEG Financial Analytics Plugin, synthesizes the gathered data into a report with six parts: a consensus estimates table, a historical financials summary, valuation metrics, price performance, the macro backdrop and an investment thesis summary. Among the valuation metrics is the forward price-to-earnings ratio, which the command defines as:

```
forward P/E = price / consensus EPS
```

EPS stands for earnings per share. The consensus EPS is the analyst estimate, one of the measures that the command retrieves earlier by calling `qa_ibes_consensus`.